Credentials and base URLs for the beta Safety Cases API differ between the Claude API, Claude Platform on AWS, and Claude Models on Google Cloud (Anthropic managed), but one header is common to all of them. Whether a call lists Safety Cases, reads one, or submits the team's response, and whichever platform it targets, it must include `anthropic-version`.